**`Application.onCreate` and teardown in `contact-center/android`**

`Application.onCreate` is where the Zoom Contact Center SDK for Android must be initialized, according to the `contact-center/android` skill in the partner-built Zoom plugin (anthropics/knowledge-work-plugins). The skill places this rule among its hard guardrails. A second guardrail covers the other end of the lifecycle and requires that services be released on teardown.

```
Application.onCreate   // initialize the SDK here
```